**Positioning a Zoom app's off-screen webview on the Layers canvas**

When a Zoom app's Off-Screen Rendering (OSR) webview has to appear at a given spot on the Layers canvas, five options control it. Left unset, it sits at `x` 0 and `y` 0, fills the full rendering width and height, and stacks at `zIndex` 1. Position and size are given as `PixelValue` (a px string, a percent string or a number) within the OSR target area. The Layers API reference of the partner-built Zoom plugin, in Anthropic's knowledge-work-plugins repository, names the Zoom Apps SDK method as `drawWebView`:

```typescript
drawWebView(options: DrawWebViewOptions): Promise<GeneralMessageResponse>
```